**The Claude in Chrome connector in a Cowork task**

The Claude in Chrome connector lets Claude, working in Cowork, open a procurement portal in a new browser tab and fill out intake forms directly. While doing so, Claude reads the vendor details from files in the folder you selected. In Claude Academy's vendor onboarding example, Claude completes the vendor intake form in the Chrome tab and leaves it ready for the user to review and submit.